**Channel removal rules in Claude Tag**

The channel removal rules are one part of the Claude Tag channel and workspace rules, which cover setup, removal, and Enterprise Grid. They are what to check when a request to remove a Slack channel returns `400`. Failures of other kinds are handled in Claude Tag API troubleshooting instead. Both apply to the Claude Tag API, which is in beta and available to Claude Enterprise organizations only.